`disableNonessentialServices`, set to `true` in Claude Desktop on third-party (3P), stops the app from reading the status of a Code session's GitLab merge requests and Gerrit changes. For GitLab, the egress allowlist `allowedEgressHosts` can't do this job, because the list doesn't limit status reads from GitHub or GitLab. Those reads go through the user's own `gh` and `glab` sign-ins.